# Worked example: planning Claude Desktop on 3P for a company that uses Okta

Priya is an IT administrator who has been asked to deploy Claude Desktop on 3P with Claude models served by Google Cloud's Agent Platform, the service formerly called Vertex AI. Her colleagues sign in to work systems with Okta, and none of them has a Google account.

She begins with the two considerations that determine how the app should authenticate. The first is whether users have Google identities, and they do not. The second is whether per-user attribution is needed in Cloud Audit Logs, and she wants it.

For people who sign in with Okta, Microsoft Entra ID or another identity provider and lack Google accounts, two paths exist. The recommended one is in-app Workforce Identity sign-in. The alternative is to give them Google identities that Okta backs and then use in-app Google sign-in. Priya takes the recommended path.

Her choice does not remove the Google Cloud setup, which is completed once per project regardless of authentication approach. She confirms that she has Owner or Editor access to the project and enables the Vertex AI API in the Google Cloud console.

Next she opens Model Garden. Each Claude model she plans to deploy has to be turned on individually with **Enable**. Because model availability varies by region, she first decides which region she will set as `inferenceVertexRegion` and enables the models in that region. Access comes after that, since every authenticated principal needs permission to call the model.